**Timeline of a meeting request in the Zoom plugin's orchestration pattern**

The partner-built Zoom plugin for Claude includes a guide, "Meeting + Webhooks + OAuth Refresh Orchestration", that lays out a minimal flow from a client request to updated meeting state. The steps run as follows.

**Step 1: the client request arrives.** The app asks `TokenBroker`, its central access token cache, for a token through `TokenBroker.getToken()`. The cached token comes back only if one exists and more than 60 seconds (`60_000` ms) remain before `expiresAt`. In any other case the call starts a refresh or joins one already running.

**Step 2: the meeting is created.** The function `createMeeting(tokenBroker, userId, payload)` sends `POST /v2/users/{userId}/meetings` to `https://api.zoom.us` with a JSON body, a Bearer token and a URL-encoded `userId`. A 401 response leads to `tokenBroker.forceRefresh()` and exactly one retry:

```ts
let res = await call();
if (res.status === 401) {
  await tokenBroker.forceRefresh();
  res = await call(); // retry once with fresh token
}

if (!res.ok) throw new Error(`create_meeting_failed:${res.status}`);
```

Here `call()` is the inner function that fetches a token and makes the POST.

**Step 3: the result is stored.** The app persists the meeting together with an idempotency key.

**Step 4: Zoom sends webhooks.** They arrive at the app's ingress endpoint.

**Step 5: the signature is verified.** For a regular event, the Express `handleWebhook` skeleton answers HTTP 401 with `invalid_signature` when the check fails.

**Step 6: the event is enqueued.** A verified body is written to a durable queue through `enqueue`, and only after that write does the handler return HTTP 200 with `ok`.

**Step 7: state changes.** A projection worker applies the queued event to the meeting's state.